A plugin marketplace hosted on the same origin as an organization's bootstrap server can receive the headers that Claude Desktop on third-party (3P) deployments uses for its bootstrap config fetch. This happens if the marketplace's `allowedPluginMarketplaces` entry contains the following setting:

```
credentialKind: "inferenceCredential"
```

The forwarded headers include both the fixed ones and the ones printed by a helper executable, which means the values from `bootstrapHeaders` and from `bootstrapHeadersHelper`.